A developer notices that Claude's conclusion about a report doesn't add up and wants to know why. The place to look is the `thinking` blocks. When thinking is used with the setting below, those blocks contain a summary of the reasoning:

```
display: "summarized"
```

Reviewing that summary can bring a mistaken assumption or a broken step of logic to light. Inspecting summarized reasoning in this way, after an answer seems off, is the advanced anti-hallucination technique named chain-of-thought verification. Like the other methods, it cuts down on hallucinations without removing them all.